**`~~HRIS` in the HR plugin**

`~~HRIS` marks the human resources information system category in the HR plugin of Anthropic's knowledge-work-plugins repository. Plugin files use it for whatever HRIS the user has connected. No MCP (Model Context Protocol) server is included for this category. The options listed for it are Workday, BambooHR, Rippling and Gusto, and any other HRIS with an MCP server can also fill the placeholder.